`AgentCoreBedrockInvokePolicy` is an IAM policy generated by the CDK stack of Anthropic's archived riv2025-long-horizon-coding-agent-demo. It uses the pattern `anthropic.*`, which is too narrow: Bedrock cross-region inference profiles are named `us.anthropic.*`, and the pattern does not match them. According to the repository's LEARNINGS.md, this must be fixed in the CDK stack itself so that a deployment works out of the box, without manual patching.